`before_id` is an optional string query parameter accepted by List Workspace Members in the Claude API. It carries the ID of an object to use as a cursor, that is, a reference point for pagination. Supplying it makes the endpoint return the page of results immediately before that object:

```
GET /v1/organizations/workspaces/{workspace_id}/members?before_id={first_id}
```

The placeholder `{first_id}` represents the `first_id` field of the current page's response.